**Personal key or service account key: identity and end of life**

Personal keys and service account keys became available to create in the Claude Console on August 27, 2026. Each is linked to an account and has that account's permissions.

- A personal key acts as you. It stops working when you leave the organization.
- A service account key acts as a service account. It stops working when that account is archived.

Workspace API keys remained supported alongside them as a legacy option.